A waterfall chart can trace Q3 deferred revenue from beginning balance through bookings, revenue recognized and adjustments to ending balance. An accountant can obtain such a rollforward chart by stating what it should show to Claude in Excel. Any supporting helper table is created where necessary, and a first attempt that misses the mark gets rebuilt.